**Matching a socket address to a session**

A report about a dropped cross-session message in Claude Code can name the other session by an address like `uds:/tmp/cc-socks/13605.sock`. With several sessions running on the machine, the owner of that address can be found by checking them one at a time. Type `/status` in each and look for the same value in the row called `Peer address`.